**Keeping one customer's misuse from affecting a whole Claude platform**

If one end customer of a platform built on Claude misuses the service, the platform would prefer that any restriction or ban land on that customer rather than on its entire organization. That narrower enforcement depends on Anthropic being able to distinguish one customer's requests from another's. The feature that provides the distinction is the user profile, an opaque ID assigned to each end customer and sent on each request for them.